**Could my org:admin token end up somewhere other than Anthropic?**

*My dotfiles point `ANTHROPIC_BASE_URL` at a local proxy. I'm about to export an admin OAuth token for the Admin API in that terminal.*

Yes, it could. A proxy or gateway named in `ANTHROPIC_BASE_URL` gets the admin token, so clear the variable before exporting:

```bash
unset ANTHROPIC_BASE_URL
export ANTHROPIC_AUTH_TOKEN=$(ant auth print-credentials --profile admin --access-token)
```

This has a side effect. As long as the variable stays unset, calls from that shell skip your proxy, including ordinary ones you make after the admin work. When you finish, unset `ANTHROPIC_AUTH_TOKEN`, activate your previous `ant` profile, and then either set `ANTHROPIC_BASE_URL` again or close the shell.